**I'm fairly new to all this. On my Ubuntu laptop I keep Claude open in a browser tab. What would the Linux desktop version change for me?**

It changes where you work with Claude. Claude Desktop for Linux, which Anthropic released in beta on June 30, 2026, gives Claude its own app, as an alternative to a browser tab or the terminal. In your case, you would open the Claude Desktop application on Ubuntu in place of that tab. Someone who reaches Claude from a terminal has the same option. The app holds chat, Claude Cowork, and Claude Code together, and the beta runs on Ubuntu and Debian.